**Reference material for low-latency Zoom events**

Some Zoom integrations are better served by WebSockets than by webhooks because they need persistent connections, faster event delivery, or have security constraints to meet. Once a request has been routed to a low-latency event workflow and one of those conditions applies, the partner-built Zoom plugin for Claude offers a dedicated reference skill. It is found in Anthropic's knowledge-work-plugins repository on GitHub under the name `setup-zoom-websockets`, and its slash form is `/setup-zoom-websockets`.